**Q: I sell a tee in S, M and L, plus some items with no sizes. How does Claude Commerce Agents model that, and which id goes in the cart?**

Records in Anthropic's anthropics/commerce-agents repository have three shapes. A plain product has no options. A family has `options`, and its details list its variants:

```json
{"product_id": "P-88", "title": "Trail Tee", "price": 24.0,
 "options": {"size": ["S", "M", "L"]}}
```

A variant has its own id, price and stock, one value per option in `option_values`, and the family's id in `variant_of`:

```json
{"product_id": "V-1", "price": 24.0, "in_stock": true,
 "option_values": {"size": "S"}, "variant_of": "P-88"}
```

Cart, price and restock writes take a plain product's id or a variant's id, not a family's. Pause, promotion and content edits may name the family.